After a deploy, a nonprofit's grant-writing assistant cannot start agent sessions. The developer's handler lumps two status codes together under "bad key," so she cannot tell whether the key failed to load or whether it loaded and was refused.

Claude Managed Agents endpoints (beta, header `managed-agents-2026-04-01`) separate the two cases. Status 401 with `error.type` of `authentication_error` means the API key is invalid or missing. Status 403 with `permission_error` means the API key doesn't have permission for this operation.

On a 401, she checks that a valid key is being sent, either in the `x-api-key` header or as `Authorization: Bearer <key>`. On a 403, the question is what the key is allowed to do, and the call needs a key with permission for that operation. Splitting the handler by status shows which check to run.